Re-granting access to a cloud account that's already linked can get blocked at the **Next** button in the Verification Portal for Claude Platform. If so, write to Anthropic support and point out that the link already exists. A new link can be blocked too, since the portal caps how many accounts an organization may link on each cloud, and either your account team or Anthropic support can help you link more. Both blocks show up as “Account limit reached”.